**Ninety editing tools, two in use**

"Trim the first ten seconds and add captions" needs two operations. The video-editing assistant that receives this request, built on the Claude API, exposes ninety: color grading, audio ducking, transitions, export presets and more. All ninety definitions are placed in context before the user types anything.

Tool search fits exactly this shape, where many tools exist and only a few are relevant per request. The schemas, meaning the definitions that describe each tool, are not all loaded upfront. Claude searches the tool set and loads only those that bear on the request, such as trimming and captioning here.

A later request for a color correction brings in another schema the same way. Definitions loaded through tool search are appended instead of swapped, so the prompt cache is preserved as the editing session goes on.